Kwame runs a Java relay that streams Claude's replies to a browser and logs each event along the way. He wants the log to include events whose names his version of the library does not know, and he has considered parsing the raw stream himself to catch them.

Upgrading is the simpler route. Server-sent events are the named messages that a server pushes over a streaming connection, and in version 2.74.0 (2026-10-20) the Anthropic Java SDK client began yielding server-sent events with unrecognized event names. Code that consumes a stream on 2.74.0 or later should therefore be ready for an event name that it has no branch for.

Kwame's team also uses the SDK's Google Cloud module. In the same 2.74.0 release, that module switched to the v1 endpoints and gained the organization endpoint.